Added hosts are part of undoing a certificate authority (CA) change on a Docker Compose Claude Enterprise MCP tunnel where you supplied the CA: each gets a copy of the certificate reissued from the old CA. All of that must be done before the new CA is revoked, and the old CA must not be revoked. Revoking the unused certificate comes last. The route is open only while the old CA is active and more than 90 days from expiring. It repeats the install, setup and check steps, putting the old files back in `data/own-ca/`.